Nobody gets access by default, only approved people and systems may open the audio, and every time one does, the access is logged. Encryption covers the trip from the Claude app to Anthropic's servers, and after saving, a separate key protects each recording along with its transcript. These are the safeguards Anthropic applies to shared voice recordings, the voice mode and dictation audio that Free, Pro, Max, and Ultra users can opt to share from Claude for iOS and Android.